**I'm guessing `zoom_events_vod_reports:read` gives me a whole bundle of reports, like attendance and surveys for on-demand content. Is that so?**

No. The classic OAuth scopes reference in the Zoom plugin, kept in anthropics/knowledge-work-plugins, ties `zoom_events_vod_reports:read` to exactly one API: Get VOD channel registration report. The admin version, `zoom_events_vod_reports:read:admin`, lists that same single API. VOD here means video on demand. Reports such as Get session attendance report and Get event survey report belong to another family, `zoom_events_reports:read` and `zoom_events_reports:read:admin`, which cover Zoom Events reports.